A product lead asks whether the higher score of a Claude-powered auction-listing describer means that it will do better on lots it has never seen. The developer can answer only if some eval cases played no part in the tuning.

That is the job of the train/test split in eval hill-climbing (`/claude-api hillclimb`). Train cases are the ones the analyzer reads to understand failures and propose changes. Test cases are held out: their transcripts are never opened, and their content never informs a change. The headline score comes from the test split, and train improvement is only supporting detail. The split is the only thing separating a real improvement from an overfit one, a gain that merely fits the cases studied. A developer who has kept the test transcripts closed can give the lead a credible number.